Feedback on MCP Apps, the actively developed extension for building interactive UIs on the Model Context Protocol (MCP), is sorted by scope. Someone with a concrete problem or an idea for an improvement opens an issue at https://github.com/modelcontextprotocol/ext-apps/issues. Someone who wants to talk more broadly about the extension's direction joins a separate venue in the same `ext-apps` repository: GitHub Discussions, found at https://github.com/modelcontextprotocol/ext-apps/discussions.